Hot leads in the speed-to-lead skill, part of Anthropic's Small Business plugin, receive the same reply structure as Qualified leads. Two things change: a human is told immediately, and the ask becomes more direct. The routing message sent to the owner closes with a single instruction rather than a summary or options. The skill's made-up example:

```
🔥 HOT — Marcus Ilo, Corwin & Bay Management
No cooling, 40,000 sq ft commercial floor, needs same day.
9 buildings, existing portfolio-sized prospect.
I replied saying you'd call in the next few minutes.
→ Call 503-555-0142 now.
```